`/demand-received` is the command that invokes the demand-received skill in the litigation-legal plugin of Anthropic's claude-for-legal repository. Its argument hint shows a path to the incoming letter and a custom slug option:

```
argument-hint: "[path-to-incoming] [--slug=custom-slug]"
```

The skill's description says to use it when the user says "we got a demand letter" or "triage this demand", or when the user shares an incoming demand to evaluate.